**Can my coordinator's prompt say "spawn the extractor, then read its answer right away and continue"? I'm on Claude Managed Agents.**

Word it differently, because the answer won't be there yet. In a multiagent session (beta), spawning a subagent returns immediately, and the subagent's report arrives in a later coordinator turn. Write the `system` prompt around that timing: have the coordinator send out its tasks first, and place the steps that depend on results after the reports come in. For example: "Send each document path to the extractor in parallel. When the reports arrive, merge them and write the table to `/mnt/session/outputs/`." Subagent threads run in parallel in the same container, and only each report returns to the coordinator.